Homeowners using a solar installer's quote tool want to see when their panels pay for themselves. The answer takes a regression on past electricity use, a payback equation solved symbolically, and a chart. The developer expects to assemble and host a Python environment for all three.

The Claude API's code execution tool comes with that environment ready. Its container runs Python 3.11 on Anthropic's infrastructure, with these libraries pre-installed:

- **Data science:** pandas, numpy, scipy, scikit-learn, statsmodels
- **Visualization:** matplotlib, seaborn
- **Math:** sympy, mpmath

Claude can load the usage data with pandas, fit it with statsmodels, solve the equation with sympy and plot the curve with matplotlib. One entry in the `tools` array turns it on:

```json
{ "type": "code_execution_20260120", "name": "code_execution" }
```

No other packages can be installed at runtime, since the container has no internet access.